**List Agent Versions (Claude API, beta Agents)**

List Agent Versions is an endpoint in the beta Agents part of the Claude API reference. It lists the versions of a single agent. The request uses the HTTP GET method, and the agent is chosen through the `agent_id` placeholder in the path:

```
GET /v1/agents/{agent_id}/versions
```

A caller replaces `{agent_id}` with the identifier of the agent whose versions are wanted.